**Q: I've never written one of these and I always freeze up. What actually goes into the sample friendly payment email in the Small Business plugin's invoice-chase skill?**

In Anthropic's invoice-chase skill, the sample gentle reminder has a subject line naming the invoice number and amount: "Quick reminder: Invoice #1042 for USD 1,200". After greeting the contact by first name, the body states the invoice number, amount and due date, and notes that payment hasn't arrived: "Invoice #1042 for USD 1,200 was due on April 9 and I haven't seen payment come through yet." A link to pay online comes next. The email closes with "Thanks so much, and let me know if anything looks off on the invoice," followed by the owner's name. It is written for a customer with a good payment record.